OpenTelemetry lets a Claude Enterprise organization stream Claude Cowork events into the observability tools it already uses. For each request in a Cowork session, the events include the model, token counts, estimated cost, and duration. Admins can use these details to help judge how agentic the work is, meaning work in which Claude runs code or works with files and returns a finished result. The cost figure in each event is an estimate.